A real-estate listing writer charges each agency for its own Claude usage. One agency's requests get `403 linked_billing_required` even though they set `bill_to: "user_profile"` in `billing_policy` and the profile belongs to a real customer.

The product relies on linked billing, the Claude Platform OAuth beta feature that bills Claude API requests to the organization linked to a user profile. This error appears for organizations that Anthropic has limited to billing customers. With the first two causes ruled out (a request that bills no customer, and a profile linked to the app's owning organization), the third is the profile's `access_type`. If it isn't `passthrough`, the developer updates the profile with:

```json
{
  "access_type": "passthrough"
}
```

The change can take about 10 minutes to take effect, so a refusal right after the update doesn't show that it failed.